An independent IT consultant sets up Claude for a dozen client companies. Drafting a newsletter, she wants to tell them all that Claude can now operate desktop programs, and she checks whether that holds for every Team and Enterprise customer.

It does not. Anthropic's November 20, 2026 changelog entry says the computer use beta, in which Claude takes screenshots and works in member-approved apps in Claude Desktop, isn't available to some organizations. These include organizations with:

- the HIPAA-ready configuration
- Zero Data Retention for Claude Code
- customer-managed encryption keys
- FERPA or K-12 settings

Anthropic introduces the list with "including," so other organizations may be excluded too. Her newsletter should name these four cases and add that, elsewhere, the beta is rolling out gradually and stays off until an Owner or Primary Owner turns it on.